To save on repeated input, a log-analysis bot marks the last block of every Claude API request for caching. Since its developer began ending requests with a one-turn reminder, those requests fail validation.

That reminder is a turn-scoped system message, set with `clear_at: "next_user_message"` (beta header `mid-conversation-system-clear-at-2026-08-21`). Its blocks can't carry `cache_control`, the prompt caching breakpoint. Once a later user message clears the reminder, it is never part of a cache key, so a breakpoint there could never match. Mark the last block of the preceding user turn instead:

```json
[
  {
    "role": "user",
    "content": [
      {
        "type": "tool_result",
        "tool_use_id": "toolu_03",
        "content": "...",
        "cache_control": { "type": "ephemeral" }
      }
    ]
  },
  {
    "role": "system",
    "clear_at": "next_user_message",
    "content": "Quote log lines exactly."
  }
]
```

A bot using the top-level automatic caching field needs no such adjustment, because automatic caching skips turn-scoped messages when choosing a breakpoint.